# Quick setup compared with full setup in the litigation-legal plugin

Anthropic's litigation-legal plugin, in the claude-for-legal repository, offers two ways through its `/cold-start-interview` skill. The choice is put before the interview begins, in a short "fork-first" preamble of 3-4 lines that asks quick or full.

**Time.** The plugin puts quick setup at 2 minutes and full setup at 15.

**What is asked.** Quick setup covers only Part 0 of the interview (role, practice setting and integrations) and the path branch. It leaves the user with a role (in-house, firm associate or solo), a practice setting, a side default of plaintiff or defense, and an active matter count. Full setup runs the whole interview and adds the user's real severity × likelihood bands, a settlement-authority ladder for in-house counsel or fee economics for a solo practitioner, the outside-counsel roster, house brief style taken from a seed brief (an example brief the user supplies), privilege-log format, demand-letter templates and landscape notes.

**What fills the gaps.** Quick setup supplies working defaults for risk calibration, house brief style and privilege conventions, and the skill writes the configuration with a `[DEFAULT]` marker on everything it did not ask about. Its closing message names defaults for risk calibration, house style and case-theory scaffolding, and warns: "When a skill's output feels off, that's usually a default you should tune — it'll tell you which."

**Moving between them.** Picking quick setup is reversible. Either of these commands can be run later:

```
/litigation-legal:cold-start-interview --full
/litigation-legal:cold-start-interview --redo <section>
```

The first runs the entire interview at any time. The second repeats a single part of it.